**Our backend is Node. Does the Zoom plugin's guide show a JavaScript way to make the Video SDK token, and does it match the Python one?**

It shows one, with a small difference. The Session Join Pattern guide in the partner-built Zoom plugin, in Anthropic's knowledge-work-plugins repository, uses the `jsonwebtoken` package:

```javascript
const jwt = require('jsonwebtoken');

function generateVideoSDKJWT(sdkKey, sdkSecret, sessionName, roleType = 1) {
    const iat = Math.floor(Date.now() / 1000) - 30;
    const exp = iat + 60 * 60 * 2; // 2 hours

    const payload = {
        app_key: sdkKey,
        iat: iat,
        exp: exp,
        tpc: sessionName,
        role_type: roleType // 0=participant, 1=host
    };

    return jwt.sign(payload, sdkSecret);
}
```

`Math.floor(Date.now() / 1000) - 30` gives the issued-at time in seconds, and `jwt.sign` signs the JWT with the SDK secret. The five payload fields match the guide's Python example, but the Node.js function has no `session_key` or `user_identity` option, which the Python function does offer.